Geekbot has a listing in the Claude marketplace at claude.com/marketplace/plugins/geekbot, where its tagline reads "Run standups and polls". The listing says that Geekbot lets users run async standups, team updates, check-ins, polls and surveys, and get progress summaries. Slack and Microsoft Teams are the two platforms it names for this work. Using Geekbot with Claude requires a Geekbot paid plan.